**`Shift` key combinations for an active selection**

`Shift` with the arrow keys extends an active text selection from the keyboard in Claude Code's fullscreen rendering, a research preview of the CLI. `Shift+↑` and `Shift+↓` also scroll the viewport once the selection reaches the top or bottom edge. `Shift+Home` stretches the selection to the start of the current line, and `Shift+End` stretches it to the end.